The Claude Console is where permissions matter when you set up Workload Identity Federation for SPIFFE workloads. SPIFFE is the CNCF standard for workload identity, and federation lets such workloads authenticate to the Claude API. As a prerequisite, you need permission in the Console to create three kinds of object for your Anthropic organization: service accounts, federation issuers and federation rules.